**Q: Where does owner-liveness-sweep keep its record of who owns what, and what's in it?**

The record is a committed file called the baseline, at `.github/owner-baseline.json` in the anthropics/claude-plugins-community repository. It maps each owner login, stored in lowercase, to the GitHub account id that the login resolved to when it was first recorded.

The `owner-liveness-sweep` action compares live results against this file. If a recorded login now resolves to a different account id, the sweep raises an `identity_changed` finding and fails the run. Two modes maintain the file: `seed` writes a fresh baseline at initial adoption, and `refresh` updates it without rewriting any recorded id.